Getting capital to small business owners faster was the reason given in June 2026 for a predictive financial model, developed with AI, that augments underwriters' decisions at a Bay Area community development financial institution. AI was also said to be supporting that lender's impact measurement and management work. Both statements came from Sachi Shenoy, speaking with Anthropic as Chief Data Officer of Pacific Community Ventures.